**What `file` means as an image source**

In a Claude Messages API image block, the source type `file` stands for a reference to an image uploaded through the Files API. The upload is a Files API operation, and the Messages API request then points to its result. This differs from the other two source types: `base64` carries the encoded picture within the request, and `url` gives the picture's web address.